An organization adopting Claude may want its employees to work with the model, or it may want the model inside the products it makes. Anthropic's enterprise solutions page names an offering for each aim: workforce deployment goes through Claude Enterprise, and product integration goes through Claude Platform. Whether the surface is a business app or a developer tool, Anthropic says that the frontier models behind it are the same.